**Reducing the context that an oversized CLAUDE.md uses**

Lowering the context cost of project instructions in Claude Code means loading less text per session. Breaking CLAUDE.md into pieces joined with `@path` imports won't achieve that, because the pieces are loaded along with the importing file; the gain is tidier organization only. Two approaches do help. Delete material that most sessions don't need, and move instructions tied to particular files into path-scoped rules, which Claude Code loads only when Claude is working with files that match.